**I have to write a short justification for the Claude model behind our support ticket router. Price is the only criterion I've got so far. What am I missing?**

Two more belong next to it: accuracy and response time. Picking a Claude model for ticket routing means balancing those against cost, so your write-up should say how much each of the three matters to your support team.

For a simple classification job, Claude Haiku 5.5 (`claude-haiku-5-5`) is strong on two of the three, since it's the fastest and the most cost-effective current model, and at `low` effort it handles simple, high-volume requests. If your tickets require deep subject matter expertise, complex reasoning, or a large volume of intent categories, the larger Sonnet model is an option to weigh against the same three factors.